# The life of a federation rule through the SDKs

A federation rule in Claude Platform's Workload Identity Federation (WIF) passes through a few operations: it is created, found, perhaps edited, and finally archived. The Python SDK groups three of them on `client.organization.federation.rules`, namely `create(...)`, `list(...)` with an optional `issuer_id` filter, and `archive("fdrl_...")`. At the HTTP level, a single rule is read with `GET` and updated with `POST` on `/v1/organizations/federation_rules/{rule_id}`.

Finding rules means crossing page boundaries, and every SDK has an idiom that fetches later pages only when iteration reaches them.

| Language | Iterate with |
| --- | --- |
| Python | `for` |
| TypeScript | `for await` |
| C# | `Paginate()` |
| Go | `ListAutoPaging()` |
| Java | `autoPager()` |
| PHP | `pagingEachItem()` |
| Ruby | `auto_paging_each` |
| Rust | `auto_pager()` |

The `ant` CLI does the same on the command line.

Listing and archiving combine when an identity provider is retired. The issuer cannot go first, because archiving an issuer or service account returns `400` as long as a live rule points to it:

```python
client = anthropic.Anthropic()
issuer_id = "fdis_01ABCDEFabcdef0123456789XY"

rule_ids = [
    rule.id
    for rule in client.organization.federation.rules.list(issuer_id=issuer_id)
]
for rule_id in rule_ids:
    client.organization.federation.rules.archive(rule_id)

client.organization.federation.issuers.archive(issuer_id)
```

Archiving is a soft delete. The rules and the issuer drop out of default list responses, yet a request with `include_archived=true` still shows them. If the code is interrupted and started again, archiving something already archived simply succeeds. All of these calls need an `org:admin` OAuth token.